**What actually happens when Claude "uses" a tool on Amazon Bedrock? Does it run my function itself?**

No, Claude doesn't run your function. A tool here is a function that lives on your server and that you describe to Claude with a tool schema. One full tool use cycle with Claude on Amazon Bedrock has four steps:

1. Claude requests a tool.
2. Your server executes that tool.
3. Your server returns the results to Claude.
4. Claude incorporates that information into its final response to the user.

Suppose a user asks "What time is it?" Claude requests a `get_current_datetime` tool, your code runs it and sends back the timestamp, and Claude then writes a natural-language reply containing that date and time. Steps two and three are the developer's responsibility.